**When terse answers change the next question**

A tech-support agent built on the Claude API is told to answer more briefly. A customer who previously got a full explanation now gets two lines, and may ask something different as a result. The rest of the conversation can then take another path, which a look at single replies won't reveal. The measurement that captures this is an eval with responsive user turns, in which each user message reacts to the reply the agent actually gave.